**Q: Does a `404` on enrollment link creation mean the user profile is gone? My first instinct is to recreate it.**

A: Check your setup before touching the profile. On the Claude API, creating an enrollment link for an end customer's zero data retention (ZDR) application can return `404` even when the user profile ID is right. In that case, look at two things: whether your admin accepted the Platform Zero Data Retention terms in the Verification Portal, and whether the organization creating the link is set to **Customer use** there. Access can take a few minutes, so retry after a short wait if both are in place. If the error continues, ask your account team.